**Q: Auditing an old pin of the Anthropic Python SDK. When did token budgets, user profiles, cache diagnostics and the workspace ID header helpers land?**

They arrived in three releases. Token budgets and `user_profiles` were added in version 0.96.0 on 2026-04-16, the release that also added `claude-opus-4-7`. Support for the cache diagnostics beta followed in version 0.102.0 on 2026-05-13. Helpers for reading the workspace ID from response headers were added to the client in version 0.123.0 on 2026-08-18. Cache diagnostics did not stay in beta: version 1.9.0, released on 2026-09-28, reported it as generally available (GA), with `diagnostics` on `Message` and `MessageCreateParams`.